Reaching Claude through Amazon Bedrock, Claude Platform on AWS, Google Cloud or Microsoft Foundry from Python uses client classes that already come with the base `anthropic` package, so every import has the form `from anthropic import ...`. Extra dependencies are required for five of the six classes: `AnthropicBedrock`, `AnthropicBedrockMantle`, `AnthropicAWS`, `AnthropicVertex` and `AnthropicGoogleCloud`. Microsoft Foundry is the exception, because the base install of the Anthropic Python SDK is enough for `AnthropicFoundry`.

```bash
pip install anthropic
```